**Q: Is there anything that stops a PR Steward force-push before it even reaches GitHub's branch rules, and can I rely on it?**

There are two checks, and neither is a guarantee. PR Steward is the agent that works on your open GitHub pull requests. In an Anthropic-hosted environment, a command that merges, turns on auto-merge, or force-pushes meets these checks before GitHub's branch rules apply. First, permission rules deny the usual commands for those actions. Second, auto mode's check judges commands that no rule matches. The rules match a command's text, and the check is a model's judgment, so a command written another way can pass both. Use GitHub's branch rules to control these actions, remembering that they apply only on branches that have rules.